**File name alone, or the directory too?**

*Terse version: prompts for Claude's text editor tool. Include the folder or not?*

Include it when it is needed to pin down the file. Paths should be stated clearly in prompts for `str_replace_based_edit_tool`, particularly when you work with multiple files or with files spread over different directories. Compare two requests. "Review my helper file" is the less helpful one, because it gives neither a file name nor a location. "Can you check my utils/helpers.py file for any performance issues?" is better: it supplies the directory (`utils`), the file (`helpers.py`) and the goal of the review. The advice applies to the models that support the text editor tool, including `claude-opus-5-6`.